While editing the configuration that her server delivers to Claude Desktop, an administrator at a law firm mistypes a connection value. Her model list also contains an entry for a model that is not from Anthropic. She worries that the rest of the firm's settings will vanish along with the bad lines.

For third-party (3P) deployments, Claude Desktop v1.32352.0 (2026-08-17) limited the damage in both cases. A served configuration with an invalid connection value was changed to report that field by name and to keep the organization's other settings in force. A non-Anthropic model entry began to be skipped with a warning, where it had earlier invalidated the whole configuration.

With devices on 1.32352.0 or later, she reads the reported field name and corrects that value on the server. The warning tells her that the non-Anthropic entry was skipped.